Employees at Omar's law practice use standard Claude Desktop. He has noticed that the sign-in screen links to **Use your Claude API account**, where anyone can sign in with Claude Console or enter an API key, and he has been emailing reminders asking people not to use it.

A managed setting replaces the emails. On Claude Desktop 4.16336.0 or later, Omar can set `deploymentMode` to `1p` in a managed profile, which stops the Claude API account sign-in on devices running standard Claude Desktop. He should first make sure that the devices are on that version or newer. The profile applies at the app's next launch, so a copy of Claude Desktop that is already open can still offer and accept the sign-in until it is restarted.